The database in a self-hosted Claude Managed Agents deployment is where the server, `cma-server`, keeps its data, and it must be PostgreSQL 16 or later. The server can also run with no database. In that case its data is held only in memory and is erased whenever the server restarts. What the server stores includes agents, sessions, and the history of each session.